Signing in to Claude Desktop with single sign-on takes three extra hosts: `sso.claude.com`, `auth.workos.com`, and `api.workos.com`. They come on top of six that apply whenever a user signs in:

- `claude.ai`
- `assets-proxy.anthropic.com`
- `captcha.claudeusercontent.com`
- `hcaptcha.com`
- `*.hcaptcha.com`
- `challenges.cloudflare.com`

These are the sign-in hosts that a firewall must allow, alongside the Firewall rules list, when Claude Desktop 3P is deployed with the Enterprise Admin Console.